**Some Macs lack Company Portal**

Noor supports a film production company whose staff sign in to the LLM gateway through the OS Microsoft Entra broker, which is Company Portal on macOS. A few editors' Macs don't have it, and those editors can't log in.

In Claude Desktop on third-party (3P), the `browserFallback` attribute of the `inferenceGatewayOidc` object lets the `broker` sign-in flow continue in the system browser if the OS broker is missing or reports a fault. Noor sets `browserFallback: true`, registers the redirect URIs of both flows, and leaves `resource` unset.

Two consequences follow. After a fallback, the app stores any refresh token that the identity provider returns. Also, a Conditional Access policy that checks the device can refuse the browser sign-in. `inferenceGatewayOidc` is deprecated in favor of `inferenceIdpOidc` but keeps working, with no end date set.